The sample batch output of the outreach-composer skill, in Anthropic's Small Business plugin, describes outreach to 12 prospects this way:

```
Structure: same 4-message sequence for all 12.
Personalization: each message 1 opens with that company's own trigger —
no shared opener, no merge-field templating.
```

A trigger is something specific to the company, such as a job posting or a newly opened second location. For Alder Ridge, a made-up company in the sample, the entry reads "No trigger found — honest cold intro, shorter."